The `/tabular-review` skill in Anthropic's corporate-legal plugin names specific tools for producing its spreadsheet. For Excel, it uses Claude in Excel (Office agent) if available, with `openpyxl` as the fallback. For Google Sheets, it lists a Sheets MCP if available, the Sheets API via ADC, and a CSV-import fallback. The two outputs follow the same workbook structure, which is described in the skill's reference files `references/excel-output.md` and `references/gsheets-output.md`.